**Isn't server-side fallback just a Fable thing?**

*A colleague told me that only Fable models can hand a refused request to another model. We use `claude-sonnet-5-6` and `claude-mythos-5-2`.*

Your colleague's list is too short; both of your models are supported. Server-side fallback, where the API retries a refused request on a fallback model, covers four families:

- **Fable:** `claude-fable-5`, `claude-fable-5-1`, `claude-fable-5-2`
- **Mythos:** `claude-mythos-5-1`, `claude-mythos-5-2`
- **Opus:** `claude-opus-5`, `claude-opus-5-5`, `claude-opus-5-6`
- **Sonnet:** `claude-sonnet-5-5`, `claude-sonnet-5-6`

The feature is in beta and uses the beta header `server-side-fallback-2026-07-01`. It is available on two platforms, the Claude API and Claude Models on Google Cloud (Anthropic managed), with beta status on both.